A confirmation step now stands between a press of `x` and the end of a review in progress, as of Claude Code 2.1.281. The change covers a running `/ultrareview`: instead of stopping it straight away, Claude Code asks the user to confirm. The place where this prompt appears is the background tasks list, which is opened with the `/tasks` command.